The Claude Academy course "Introduction to Evals" offers a completion badge, and learners earn it by passing the course's graded quiz. The course teaches evals, which are tests on your own cases that give you a number to decide from, across four main lessons built around a fictional engineering consultancy called Meridian. Passing the quiz is the condition attached to the badge.